An expense tracker's old networking layer had a long chain of conditions that removed settings from each request depending on the Claude model in use. The developer moving the app to Apple's Foundation Models framework asks whether that chain has to come along.

It can be deleted. Sending a field that a model rejects is a hard error, so Claude for Foundation Models (a beta Swift package for the OS 27 betas) determines which request fields to send. It reads the capabilities that each `ClaudeModel` declares: sampling parameters, effort levels, adaptive thinking, structured output and image input. The compiled-in constants already carry the right ones.

```swift
let model = ClaudeLanguageModel(name: .opus5_5, auth: auth)
let session = LanguageModelSession(model: model)
```

Two duties remain with the developer. An effort level he sets must be one the model accepts, and a model ID that has no constant needs its capabilities declared by hand.